The browser use tool (`browser_toolset_20260801`) on Claude Platform lets Claude interact with webpages in a browser run by your application. It supports these models: `claude-fable-5-2`, `claude-mythos-5-2`, `claude-fable-5-1`, `claude-mythos-5-1`, `claude-fable-5`, `claude-mythos-5`, `claude-opus-5-6`, `claude-opus-5-5`, `claude-opus-5`, `claude-sonnet-5-6`, `claude-sonnet-5-5`, `claude-sonnet-5`, `claude-haiku-5-5`, and `claude-opus-4-8`. The list contains 14 model IDs in total.